Greta, a technical writer, opens a skill file expecting to find a ranking algorithm and a full guidelines template, and finds neither there. She wonders whether something is missing.

Nothing is missing. The Brand Voice plugin that Tribe AI built for Claude Cowork follows progressive disclosure, one of its key design decisions, which spreads material over three layers: frontmatter is lean, `SKILL.md` is focused, and detail lives in `references/`. Each of the three skills has this shape, for example:

```
skills/discover-brand/
├── SKILL.md
└── references/
    ├── search-strategies.md
    └── source-ranking.md
```

Greta finds the ranking algorithm in `source-ranking.md` under the `discover-brand` skill, and the full output template in `guideline-template.md` under the `guideline-generation` skill's `references/` folder. Each `SKILL.md` handles orchestration.